**Q: We send Claude Code through an LLM gateway with `CLAUDE_CODE_SKIP_VERTEX_AUTH` set. I expected `apiKeyHelper` to rerun on both 401 and 403. Does it?**

Only on `401` in that setup. In Claude Code v2.1.318 or later, `apiKeyHelper`, the command that produces your request credential, reruns when a request through an LLM gateway fails with `401`, but not `403`, and you set one of these variables:

- `CLAUDE_CODE_SKIP_VERTEX_AUTH` for Google Cloud's Agent Platform
- `CLAUDE_CODE_SKIP_ANTHROPIC_AWS_AUTH` for Claude Platform on AWS
- `CLAUDE_CODE_SKIP_MANTLE_AUTH` for Amazon Bedrock Mantle

The rerun on both `401` and `403` is for requests to the Anthropic API. In either case, it applies only when the helper's output is the credential Claude Code sends and `ANTHROPIC_AUTH_TOKEN` isn't set.